While wiring up an assistant for a warehouse inventory system, a PHP developer gets stuck on two things: where to declare the tools that Claude may use, and which `use` statements to write for the classes involved.

Claude Managed Agents (beta) has an agent toolset, declared as an entry in the agent's `tools` array. In the PHP SDK (1.0.0 or later) it is built with `BetaManagedAgentsAgentToolset20260401Params::with()`. The `defaultConfig` argument sets the toolset's defaults, and `configs` holds settings for individual tools. The toolset, tool config and policy classes all live in `Anthropic\Beta\Agents`.

```php
use Anthropic\Beta\Agents\BetaManagedAgentsAgentToolset20260401Params;
use Anthropic\Beta\Agents\BetaManagedAgentsAgentToolsetDefaultConfigParams;
use Anthropic\Beta\Agents\BetaManagedAgentsAutoPolicy;
use Anthropic\Beta\Agents\BetaManagedAgentsWebSearchToolConfigParams;

$agent = $client->beta->agents->create(
    name: 'Inventory Helper',
    model: 'claude-opus-5-6',
    tools: [
        BetaManagedAgentsAgentToolset20260401Params::with(
            defaultConfig: BetaManagedAgentsAgentToolsetDefaultConfigParams::with(
                permissionPolicy: BetaManagedAgentsAutoPolicy::with(),
            ),
            configs: [
                BetaManagedAgentsWebSearchToolConfigParams::with(enabled: false),
            ],
        ),
    ],
);
```

Here the default sets a permission policy, and the single per-tool entry disables web search.